**Deciding what to fix first in an agent that uses tools**

A Claude agent built on the Messages API can have several weaknesses at once: tool calls that go wrong, slow responses, high spending. To choose among them, ask which one troubles you or your users the most, and make that the starting point. Then pick the remedy that deals with that particular problem. If waiting is the biggest complaint, for example, run independent tool calls in parallel and stream so that users see which tool Claude chose.